**Two people seeing one conversation list**

On a device used by more than one person, two Office users can end up looking at the same chat history. This can happen where Office fails to provide the Microsoft Entra ID sign-in, which lets both of them resolve to one identity in the add-in. Outside that case, Claude for M365 separates them: each person who signs in to Office is shown only their own conversations, with the earlier user's left out.